Prompt cache entries in Claude Managed Agents (beta) sessions have a TTL, or time to live, of 5 minutes by default. Turns that follow one another inside that window benefit from cache reads, and cache reads reduce per-token cost. A session's `usage` shows the effect in `cache_read_input_tokens`, the count of tokens that were read from the prompt cache.